Support staff for a funeral-home obituary drafting tool want an internal screen that shows "remaining budget" so that they can explain refusals over the phone. The tool bills each funeral home's own Claude organization through Linked billing (Claude Platform OAuth, beta), and the refusals carry the error `linked_organization_spend_limit_reached`.

That screen can't be filled from the platform. The app can't see a customer's cap or how much of it has been used, and the error doesn't say which cause applies. A call script works better. Staff ask the customer to check three things:

1. Their spend cap for the app, the monthly limit on what it can bill them, on the Linked platforms page.
2. Their organization's **Monthly spend limit**, which covers all of their usage.
3. Their credit, because a lack of credit that can pay triggers the same error.